**Working in Claude Code without routine permission prompts**

To let Claude Code carry on without the usual approval requests, with a safety check in the background screening most of its actions, cycle with Shift + Tab to the permission mode called Auto mode. The check covers most actions, not all of them. You may still be asked something: after an action is blocked, the usual result is that Claude either takes a safer route or requests your go-ahead.